Beekeeping handbooks from a hobby-farming site keep hitting the length limit partway through the chapter on swarming. The developer's fix so far is to regenerate the whole handbook and hope it comes out shorter.

Resumable Messages on the Messages API let Claude continue the same turn instead. The feature is in beta, so the request has to include its beta header:

```
anthropic-beta: resumption-2026-10-08
```

A beta header gives access to experimental features and new model capabilities before they become part of the standard API. Along with the header, the request sets `resumption` to type `enabled`. When the response stops at `max_tokens`, the API can return a resumption token, which the site sends back with the complete blocks. On the Claude API, Claude Opus 4.8 and Claude 5 and later models support this. A short response might not get a token.